**How many user profiles do we need before turning on Enterprise Frontier Safeguards for our customers?**

*I'm scoping the rollout and want a number.*

The number depends on a step that comes earlier: classifying each offering as promptable or non-promptable. Anyone serving their own customers ("end customers") with Enterprise Frontier Safeguards (EFS), or with zero data retention (ZDR) on certain models, does this first. A promptable offering lets end customers give Claude open-ended instructions and get open-ended output. A non-promptable one reliably limits the instructions, the output, or both.

That classification sets how many user profiles you need, and it also sets which end customers the offering can serve. Classify first, then take the EFS rules from Anthropic's requirements for promptable and non-promptable offerings.